Once an organization has used up its 1,550 free hours for the month, two containers that each run 10 more hours cost $1.00 USD in total, because every additional hour is priced at $0.05 USD per container. The free allowance belongs to the organization and is granted monthly. This is the execution time pricing of the Claude API's code execution tool, and it matters only for requests without a qualifying web tool, meaning `web_fetch_20260209` or later, or `web_search_20260209` or later.